**Q: We're already in production on a Claude model. How do we tell whether upgrading or switching is worth it?**

Begin by creating benchmark tests specific to your use case. A good evaluation set is the most important step in the whole process. Then run the tests with your actual prompts and data, and compare the candidate Claude models on three points:

- Accuracy of responses
- Response quality
- Handling of edge cases

Finally, weigh the performance differences against the cost differences. For example, a team deciding between Claude Sonnet 5.6 and Claude Opus 5.6 would run both on the same evaluation set, compare them on those three points, and judge whether any gain justifies the cost.